**Worked example: deciding a connector request with the Anthropic TypeScript SDK**

An administrator wants to go through the organization's connector requests and approve or deny one of them. The methods are beta and sit under `client.beta.organization`, where `client` is the SDK client and `params` is the parameters object for each request.

She begins with the requests.

```ts
const org = client.beta.organization;

const requests = await org.connectorRequests.list({ ...params });
const request = await org.connectorRequests.retrieve(directoryConnectorID, { ...params });
```

The first call is GET /v1/organizations/connector_requests and returns a `BetaConnectorRequestsPageCursor`. The second is GET /v1/organizations/connector_requests/{directory_connector_id} and returns a `BetaConnectorRequest`. A request is addressed by its directory connector ID.

For context, she then reads the organization's connectors, which are a different resource addressed by a connector ID.

```ts
const connectors = await org.connectors.list({ ...params });
const connector = await org.connectors.retrieve(connectorID, { ...params });
const roles = await org.connectors.rbacRoles.list(connectorID, { ...params });
```

Listing maps to GET /v1/organizations/connectors with a `BetaConnectorsPageCursor` result. Retrieving maps to GET /v1/organizations/connectors/{connector_id} with a `BetaConnector` result. The last line fetches the connector's RBAC (role-based access control) roles from GET /v1/organizations/connectors/{connector_id}/rbac_roles as a `BetaConnectorRBACRolesPageCursor`.

Finally she records the decision.

```ts
const decided = shouldApprove
  ? await org.connectorRequests.approve(directoryConnectorID, { ...params })
  : await org.connectorRequests.deny(directoryConnectorID, { ...params });
```

Here `shouldApprove` is her own boolean. Each branch sends a POST to /v1/organizations/connector_requests/{directory_connector_id} followed by `/approve` or `/deny`. Since both methods return a `BetaConnectorRequest`, `decided` has the same type either way.